The tres-rollup-review skill in the TRES Finance plugin for Claude Code has no separate config-validation check. The create mutation for rollup rules already enforces date order, identifiers on the wrong direction, mutually exclusive prefixes and a bad `cutoffTime`, returning such errors as blocking `validationIssues`, so Claude is told not to re-validate them. The skill also regards a start date set to clear a locked period as a good use rather than something to flag, with the end date left open.